**Do I have to write the device-management profile for Claude Code from scratch, or is there something to copy?**

Starter templates exist. The MDM examples repository has them for Jamf, Iru, Intune, and Group Policy:

https://github.com/anthropics/claude-code/tree/main/examples/mdm

They are starting points for deploying Claude Code managed settings, the organization-wide policy that Claude Code applies above user, project, local, and `--settings` values, apart from a few security-sensitive exceptions where a stricter lower-level value still counts. MDM or OS-level policy arrives as a macOS configuration profile or a Windows `HKLM` registry value, and it suits fleets already managed with MDM or Group Policy.